**The `status` system message after leaving auto mode**

A `system` message with subtype `status` is how the Claude Agent SDK tells an application that a session has dropped out of auto mode, the `auto` permission mode with classifier review. When `set_model()`, `setModel()` or `applyFlagSettings()` moves the session to a model auto mode doesn't support, this message arrives with `permissionMode` set to `"default"`, the mode now in effect. The fallback it reports needs Claude Code v2.1.299 or later.